Earlier events are absent from an MCP Inspector CLI poll whenever the run has no cursor, because such a poll begins at the present moment. Continuous polling is also something the CLI does not do by itself: each run makes one request. A script gets both continuity and repetition by saving the `cursor` in every result and handing it back through `--cursor` on the following run of `events/poll`, the Events extension method for protocol 2026-07-28 and later.

```bash
mcp-inspector --cli https://example.com/mcp --protocol-era modern \
  --method events/poll --event-name deploy.completed \
  --event-arg region=us-west1 --cursor "$CURSOR"
```